# Deciding Where to Look When a Zoom Cobrowse Session Fails

This guide follows the troubleshooting material of the `zoom-cobrowse-sdk` skill, part of the partner-built Zoom plugin for Claude in anthropics/knowledge-work-plugins. The Zoom Cobrowse SDK lets a support agent co-browse a web page with a customer.

**Is the browser supported?** According to the skill, the SDK works with Chrome 80+, Firefox 78+, Safari 14+ and Edge 80+. Internet Explorer is not supported. A supported browser can still be limited by its privacy mode and by the SDK's third-party cookie requirements, both covered in the Browser Compatibility guide.

**Is there an error code?** The skill's Error Codes guide sorts codes by cause:

- 1001, 1011 or 1016 means a session failed to start or a join failed.
- 1002, 1004, 1012, 1013 or 1015 means a session limit error.
- 1006, 1008, 1009 or 1010 means a PIN code error.
- 2001 means a token error.

**Is there only a symptom?** The Common Issues guide offers quick fixes for five frequent problems: the SDK not loading, token generation failing, an agent who cannot connect, fields that are not masked, and a session that does not reconnect after a refresh. For the last of these, the skill says to enable third-party cookies in the browser settings.

**Does the page involve other origins or iframes?** The CORS and CSP guide deals with cross-origin rules and Content Security Policy. It covers `Access-Control-Allow-Origin` headers, `Content-Security-Policy` headers, and the handling of both cross-origin and same-origin iframes. The skill notes that same-origin iframes need no extra setup, while cross-origin iframes need the SDK snippet injected into them.